# Welcome note for the engineer who inherits our agent billing

You will field questions about what Claude Managed Agents costs, and the right answer starts with where the agent runs.

On Anthropic's published pricing, a Managed Agents bill has two parts. The first is tokens, charged at the rates of the model that the session uses. The second is session runtime, charged at $0.08 USD per session-hour and counted only while the session's status is `running`. A spreadsheet with a token column and nothing else understates the bill.

Those rates are not universal. Four deployment cases need separate handling:

- **Amazon Bedrock.** AWS bills Managed Agents usage there, and Anthropic's published Managed Agents rates don't apply. Please don't quote them to a team that runs on Bedrock.
- **Claude Platform on AWS.** This is a different offering from Bedrock. Session token charges and runtime charges are both converted into Claude Consumption Units at the standard rate, so expect that unit when you reconcile spending.
- **Claude Models on Google Cloud (Anthropic managed).** Usage here is billed in Claude Consumption Units as well.
- **Self-hosted Claude Managed Agents.** Pricing comes from our Anthropic account team, so send them the question.

The mix-up to watch for involves the two AWS cases. When a colleague says that an agent is "on AWS", ask which offering they mean before you answer. Claude Platform on AWS leads to Claude Consumption Units, while Amazon Bedrock leads to a bill from AWS at rates other than the ones above.